When cached prompt content on the Claude API should have a lifetime of one hour, the request states that duration on the block's cache marker. With the Anthropic PHP SDK, the marker keeps its `ephemeral` type and gains a second key for the time to live. That key is `ttl`, and the one-hour value is the string `'1h'`:

```php
'cacheControl' => ['type' => 'ephemeral', 'ttl' => '1h'],
```